# Comparison: four web-platform conditions that affect the Zoom Cobrowse SDK

The Zoom Cobrowse SDK, which shares a customer's web page with a support agent, is sensitive to protocol, cookies and origins. The `zoom-cobrowse-sdk` skill in the partner-built Zoom plugin (anthropics/knowledge-work-plugins) describes four such conditions with different symptoms.

| Condition | Symptom | Response |
|---|---|---|
| Site served over HTTP | SDK does not load | Use HTTPS in production |
| Third-party cookies unavailable | Reconnection after refresh fails | Enable them in browser settings |
| Cross-origin iframe | Co-browsing does not work in it | Inject the SDK snippet |
| Cross-origin images or fonts | May not render (CORS restrictions) | Listed as a known limitation |

HTTP has development alternatives: a loopback host for local HTTP testing, or a local HTTPS endpoint with a trusted or self-signed certificate if required.

The cookie problem lies in the browser's settings. It arises in Chrome with "Block third-party cookies" enabled, in Safari with "Prevent cross-site tracking" enabled, and in browser privacy mode.

Iframes differ by origin. A same-origin iframe works with no extra setup, whereas each cross-origin one needs this loader, which creates the global `ZoomCobrowseSDK` and fetches the script from `https://us01-zcb.zoom.us/static/resource/sdk/${ZOOM_SDK_KEY}/js`:

```html
<script>
const ZOOM_SDK_KEY = "YOUR_SDK_KEY_HERE";

(function(r,a,b,f,c,d){r[f]=r[f]||{init:function(){r.ZoomCobrowseSDKInitArgs=arguments}};
var fragment=a.createDocumentFragment();function loadJs(url) {c=a.createElement(b);d=a.getElementsByTagName(b)[0];c.async=false;c.src=url;fragment.appendChild(c);};
loadJs('https://us01-zcb.zoom.us/static/resource/sdk/${ZOOM_SDK_KEY}/js');d.parentNode.insertBefore(fragment,d);})(window,document,'script','ZoomCobrowseSDK');
</script>
```

The CORS (cross-origin resource sharing) limit sits beside two rendering limits unrelated to origin. High-resolution images may be compressed, and differing screen sizes may cause CSS media query differences.